Knowing that Claude Opus 5 is called `claude-opus-5` on the Claude API does not by itself explain how Claude model identifiers operate in general. A developer with questions about how aliases work, how pinned snapshots work, or how model IDs themselves work will find the explanation on the Claude Platform page named "Model IDs and versioning", at https://platform.claude.com/docs/en/about-claude/models/model-ids-and-versions.